Priya builds internal tools for a Zoom reseller. She is drawing up the permission list for an app that will read quotes, subscriptions and product prices, and she wants to know whether each permission comes in a plain form as well as an admin form.

For these endpoints it does not. The Zoom plugin for Claude in the GitHub repository anthropics/knowledge-work-plugins includes a granular OAuth scopes reference at `partner-built/zoom-plugin/skills/oauth/references/granular-scopes.md`, which pairs each Zoom API endpoint with its permission string, called a granular scope. For the Zoom Commerce Platform, Product Catalog, Quote and Subscription endpoints, it lists only `:admin` scopes, in the pattern `zoom_commerce:<read|write>:<resource>:admin`.

Priya's list therefore contains three strings:

```
zoom_commerce:read:quote:admin
zoom_commerce:read:subscription:admin
zoom_commerce:read:product_catalog:admin
```

None of these appears without the `:admin` ending in those four tables.